**Prepare the shell before the Compose restart**

A self-hosted Claude Managed Agents server can end up making model calls with values from your own shell, because Compose hands them over. Before replacing the server API key, run `unset ANTHROPIC_BASE_URL ANTHROPIC_API_KEY ANTHROPIC_AUTH_TOKEN`. A stack built from extra files needs all of them named, `docker-compose.yml` and any `docker-compose.override.yml` included, as in `export COMPOSE_FILE=docker-compose.yml:docker-compose.egress.yml`. If the project has a custom name, export that as `COMPOSE_PROJECT_NAME`.